# Federation rules in the Anthropic Rust SDK

The Anthropic Rust SDK reaches an organization's federation rules through a chain of accessors, which are calls that lead from the client to one group of methods: `client.organization().federation().rules()`. Each method takes its own params type, and awaiting the call returns the type named for it.

Five methods cover the rules themselves. Two work on the collection path `/v1/organizations/federation_rules`: `create(RuleCreateParams)` sends `POST` there, and `list(RuleListParams)` sends `GET`. Two work on the path of a single rule, `/v1/organizations/federation_rules/{federation_rule_id}`: `retrieve(RuleRetrieveParams)` reads it with `GET`, and `update(RuleUpdateParams)` changes it with `POST`. The fifth, `archive(RuleArchiveParams)`, sends `POST /v1/organizations/federation_rules/{federation_rule_id}/archive`. Only `list` yields `Page<FederationRule>`; the remaining four yield one `FederationRule`.

The verb behind `update` follows a pattern shared with neighboring resources. Updates to service accounts, organization users, workspaces, workspace rate limits and workspace members also go out as `POST` to the resource's ID path, and each hands back the resource's own type, such as `Workspace` or `OrganizationUser`.

A rule's attached workspaces sit one accessor deeper, at `client.organization().federation().rules().workspaces()`:

| Method | Request | Result |
| --- | --- | --- |
| `list(WorkspaceListParams)` | `GET /v1/organizations/federation_rules/{federation_rule_id}/workspaces` | `Page<FederationRuleWorkspace>` |
| `add(WorkspaceAddParams)` | `POST /v1/organizations/federation_rules/{federation_rule_id}/workspaces` | `FederationRuleWorkspace` |
| `remove(WorkspaceRemoveParams)` | `DELETE /v1/organizations/federation_rules/{federation_rule_id}/workspaces/{workspace_id}` | `WorkspaceRemoveResponse` |

Of these three, `remove` alone has a workspace ID in its path, and it alone returns a response type that does not mention `FederationRuleWorkspace`.